**Can I tell ahead of an upgrade whether my sandbox pods will fail their network checks?**

*We run self-hosted Claude Managed Agents on Kubernetes in `gateway` egress mode.*

Yes. A sandbox refuses to start if it can connect to an address that should be blocked, and before upgrading in `closed` or `gateway` mode you can test this by hand. Choose a running sandbox pod in which no session has run a command. For every address and port your mode checks (for example `1.1.1.1` on 53, 80 and 443), run:

```bash
kubectl -n cma exec <pod-name> -c worker -- nc -z -w 3 <address> <port> && echo reachable
```

Seeing `reachable` means the startup check would fail. A blocked address gives you just an exit code from `kubectl`. If the error concerns the pod or `nc` itself, the test never ran.